**Q: I'm building a settings panel on top of the Claude Agent SDK for TypeScript, and I'd rather not hard-code the model list, commands and so on. Can the session tell me what it has?**

It can, through methods on the `Query` object that `query()` returns:

- `supportedModels()` gives the available models with display info.
- `supportedCommands()` gives the available commands. From Agent SDK v0.3.216 the list reflects command changes made mid-session.
- `supportedAgents()` gives the available subagents as `AgentInfo[]`.
- `mcpServerStatus()` gives the status of connected MCP servers as `McpServerStatus[]`.
- `accountInfo()` gives account information.

For one broader call, `initializationResult()` returns the full initialization result, covering supported commands, models, account info and output style configuration.

```typescript
const models = await q.supportedModels();
const servers = await q.mcpServerStatus();
```